Microsoft Ads by Markifact, a Claude marketplace plugin for working with Microsoft Ads (Bing Ads), carries the developer tier "Verified." The marketplace explains the tier this way: "Verified plugins come from developers whose identity Anthropic has verified." For this plugin, the developer in question is Markifact, so the label tells a user that Anthropic has verified Markifact's identity.